**Getting a public atlas model from the HuggingFace Model Hub**

A pre-trained public atlas can serve as the reference for mapping single-cell query data. One route downloads the file `model.pt` from the HuggingFace Model Hub into a local directory and loads the result as an scANVI model, the kind trained with cell type labels:

```python
from huggingface_hub import hf_hub_download

model_dir = hf_hub_download(
    repo_id="scvi-tools/model-name",
    filename="model.pt",
    local_dir="./downloaded_model/"
)
atlas_model = scvi.model.SCANVI.load(model_dir)
```

Swap the placeholder `repo_id` for a real repository name. The example comes from the guide to scArches (single-cell architecture surgery) in the scvi-tools skill of Anthropic's bio-research plugin, which performs the download with `hf_hub_download`.